A software consultancy sends all of its model traffic through one internal service, and an engineer has been asked to point the Claude desktop app at it. She has an address, a secret and a note about how requests authenticate.

In Claude Desktop on 3P (third-party), that service is a gateway, configured with managed-configuration keys in the Connection category:

- `inferenceGatewayBaseUrl` (Gateway base URL) takes the address.
- `inferenceGatewayApiKey` (Gateway API key) takes the secret.
- `inferenceGatewayAuthScheme` (Gateway auth scheme) covers authentication.
- `inferenceGatewayAutoModeServerChecks` is the setting named "Server-side Auto mode checks".

The stream idle timeout has its own key, `inferenceStreamIdleTimeoutSec`, whose name has no "Gateway" in it. Four of these five keys are marked as also working with the Admin Console. The exception is `inferenceGatewayApiKey`, which has no such badge.